**`/proc/net/unix` in a Claude Code runner host check**

`/proc/net/unix` is where to look for listening sockets that have a name but no file on a VM that hosts a self-hosted Claude Code runner behind the Agent Proxy (public beta). The check supports a rule: no local service, and no Unix socket that the runner's user can connect to, may forward traffic or run actions for that user. Pair it with a search of folders beyond `/run` and `/tmp` for socket files the user can write to, then stop or move any offending service.